When a date in the `system` prompt is re-rendered between two requests, the earlier `thinking` blocks sent back to Claude Mythos 5.1 stop matching the conversation that produced them. If the Claude API is enforcing its preserved-thinking check, a developer who has changed no setting gets a 400 error for that request. Nothing is discarded automatically. Having the API remove the mismatched blocks and carry on requires an explicit opt-in, and the name of that option is `drop_block`.